The Kiteworks MCP Server is a plugin listed in the Claude marketplace at claude.com/marketplace/plugins/kiteworks-mcp-server. Its listing describes its job in one line: "Securely connect AI assistants to your Kiteworks instance for file, folder, and search operations." MCP in the name stands for Model Context Protocol, which the plugin uses to link an assistant to the user's own Kiteworks instance.